A property management company already has one error handler wrapped around all of its Claude API calls. Now its developer is adding a staff-administration screen that lists and removes people in the company's Claude Enterprise (claude.ai) organization, and she has started sketching a second parser for failures from those calls.

She doesn't need one. The user-management endpoints of the Admin API, under `https://api.anthropic.com/v1/organizations/`, return errors in the standard Claude API error response shape, so the existing handler can read them.

The statuses still deserve their own messages on the screen. A role update aimed at an `owner` returns 400, and so does a removal when the identity provider manages membership through SCIM. Exceeding the shared limit of 100 requests per minute for each organization returns 429 Too Many Requests.